**Is verifying the JWT signature enough when Claude sends my authorization server an identity assertion?**

No, the signature is only one part of the validation. In Enterprise Managed Auth for Claude connectors, available on Team and Enterprise plans, the identity assertion is the signed JWT that Claude exchanges for an access token. Your authorization server handles it in this order:

1. Check that `iss` is an issuer registered for the workspace, meaning the customer's tenant in your product.
2. Fetch that issuer's keys and verify the signature.
3. Validate `typ`, `aud`, `client_id`, `exp` and `jti`.
4. Return the `access_token` to Claude.

The issuer check comes first, and the keys that you verify against are the keys of that registered issuer. The access token is returned after these checks.